**Keeping tool search off on a gateway in Claude Desktop**

An organization that runs Claude Desktop with a gateway and never configured tool search may have seen it switch on with the 2026-12-08 release, v18.57950.1. That version made on the behavior for most gateways whenever the relevant key has no value. An administrator who wants tool search to stay off has to say so explicitly, by giving the managed configuration key `toolSearchEnabled` the value `false`.